# Porting note: reusing stream-handling code for webhooks

An application that already reads a Claude Managed Agents session's SSE event stream may want to share its status logic with a webhook receiver. Webhooks (beta) report major state changes without polling, across families that include sessions, vaults, vault credentials, agents, deployments, deployment runs and environments. The stream remains the channel for most real-time interaction with a long-running session, so the port is partial.

**Translate the names.** Some session events are named differently on the two channels. A Python lookup covers two of them:

```python
STREAM_TO_WEBHOOK = {
    "session.status_idle": "session.status_idled",
    "session.status_running": "session.status_run_started",
}
```

`session.status_idled` means the agent awaits input, for instance a new user message or approval of a tool permission. `session.status_run_started` arrives whenever the status changes to `running`, including later transitions, so one-time setup code should not hang off it unguarded.

**Keep async tool handling on the stream.** With async tools, a call can wait for your answer while the session stays `running`. The `session.status_idled` webhook might not fire in that situation, so code that answers those calls must go on reading the event stream and respond as the calls arrive.

**Decide how to treat the quieter webhooks.** Three session events are informational in many applications:

- `session.status_rescheduled`: the session hit a transient error and is retrying automatically.
- `session.updated`: a property of the session changed, such as its name or configuration.
- `session.outcome_evaluation_ended`: outcome evaluation completed for a single iteration, so it says nothing about other iterations.

An endpoint receives only the event types that it subscribes to, so add the webhook spellings, not the stream spellings, to the subscription.